A sandboxed `git` command in Claude Code may fail to sign in to a private repository even after `curl -I` to the same Git host returned an HTTP response. The curl result demonstrates only that the host is reachable. Sign-in can fail because sandboxed commands can't see SSH keys, `~/.git-credentials`, `~/.netrc`, the GitHub token variables, or the `gh` configuration. Those items are hidden by `settings-hipaa.json`, the example managed settings file in the anthropics/claude-code repository.